An operations director runs a site with 85 confirmed machines. She doubts that a single drawing could hold them all legibly, yet she wants to spot the troubled area within seconds.

Above 60 confirmed machines, the floor view of the `daily-production-report` skill (Claude for Manufacturing plugin) uses its By area mode. It opens with an overview of the plant: one block per zone, coloured by that zone's worst machine and showing how many machines are in each state, for example *"Cell 3: 2 poor, 1 watch, 9 OK"*. After the overview comes one schematic per zone, in the order the zones appear on the plant's drawing, and each has its own legend line.

Because a block takes the colour of its worst machine, one poor machine among many good ones still shows in the overview. The director finds the zone there, then reads its own schematic for individual machines.